`Your apiKeyHelper script is failing` does not appear in Claude Code on the first failed attempt. When the command in the `apiKeyHelper` setting returns no key, Claude Code re-runs the script and retries the request up to two more times, so the failure surfaces within three attempts. Before v2.1.208, Claude Code spent its full retry budget resending the request with a placeholder credential and then reported a generic `401` authentication error rather than the script failure.